Kwame administers the Claude organization for an online furniture retailer with many GitHub repositories. The checkout team asks for automated reviews and help with broken checks, while the data team wants its repositories left as they are for now. He needs to know whether he can serve one group without touching the other.

He can. In Claude Ship, which Anthropic announced in beta on November 23, 2026, an admin turns on Code Review and PR Steward by repository in organization settings. PR Steward is the agent that works on failing checks, merge conflicts and review feedback. Kwame enables both for the checkout repositories and skips the data team's. The third part, Claude Approvals, starts differently, when a policy file is merged to the default branch, and such a policy can start billed reviews even where Code Review is off.